An IT lead is helping set up a plant's data feeds and has limited time for review. He asks which part of the setup deserves the most care. The Claude for Manufacturing plugin's config profile document answers directly: it calls the `### Source clocks` table "The highest-risk configuration in the plugin." The config profile is the file that every skill in the plugin reads at run time, and this table holds one row per data source, following `time-config.md`. Its five columns are Source, Timezone, Zone-aware, Observed skew and Checked.

```markdown
### Source clocks

| Source | Timezone | Zone-aware | Observed skew | Checked |
|---|---|---|---|---|
| NetSuite | America/New_York | yes | none | 2026-09-08 |
| MES production export | America/New_York | no, naive | +1h vs NetSuite | 2026-09-08 |
```

In these example rows, NetSuite is zone-aware with no skew, while the MES production export is naive and shows +1h against NetSuite.